The `organization:manage` permission in claude.ai is required to configure Inference hooks, the feature that sends governed prompts to an AI security server (an HTTPS service that the organization or its security vendor runs) for an allow or deny verdict before inference. Two roles hold this permission, Owner and Primary owner, and no other role does. The feature itself is limited by plan: only Claude Enterprise organizations can use it.